# Worked example: plan first, then bypass permissions (TypeScript Agent SDK)

A developer wants Claude to plan a refactor and then carry it out without prompts in a controlled environment. With the TypeScript Claude Agent SDK, the session starts in `plan` mode and later moves to `bypassPermissions`. That move requires `allowDangerouslySkipPermissions: true` from the start.

```typescript
import { query } from "@anthropic-ai/claude-agent-sdk";

async function main() {
  const q = query({
    prompt: "Help me refactor this code",
    options: {
      permissionMode: "plan",
      allowDangerouslySkipPermissions: true
    }
  });

  // Call this at the point where you want to switch
  await q.setPermissionMode("bypassPermissions");

  for await (const message of q) {
    if ("result" in message) {
      console.log(message.result);
    }
  }
}

main();
```

**Before the switch.** Even with the flag set, most file-tool edits outside protected paths still reach `canUseTool`, the callback that handles calls needing approval. When Claude runs a read-only shell command like `ls`, or uses `WebFetch` on a preapproved documentation domain, the call runs without the callback, regardless of whether auto mode's classifier review is on.

**After the switch.** Claude has full system access, so the developer must trust all possible operations. Deny rules, applicable `ask` rules, and hooks still come before the permission mode step and can block a tool, and the cross-session messaging safeguards continue to apply.

The callback keeps receiving some calls: tools that require user interaction, connector tools the organization set to `ask`, recognized critical-path removals (the check can miss some commands), and Bash commands flagged `Dangerous rm operation not ruled out`. Outside a cloud session, it also receives calls to custom tools that the application marks `always_ask`.